**Changing `allowed_domains` and `blocked_domains` mid-session**

`allowed_domains` and `blocked_domains` control which hosts the `web_search` and `web_fetch` tools can and cannot reach in Claude Managed Agents (beta). These lists are not frozen when a session begins. While the session is idle, a developer can change them by updating the session's tools, and the replacement lists govern the remainder of that session.